Several designers at a small agency have turned on the setup that brings Cowork's features into claude.ai chat. The studio manager filters on `chat` and on `cowork` and cannot find their activity, although he knows they have been working.

Their usage is reported under a different value. In the Claude API's beta Analytics API, `BetaAnalyticsProductFilter` includes `chat_cowork_unified`, which stands for Chat and Cowork unified, meaning Cowork's features inside claude.ai chat. When a member has it turned on, that member's chat usage and Cowork usage are reported under `chat_cowork_unified` instead of under `chat` or `cowork`.

To see those designers' activity, he filters on `chat_cowork_unified`. One condition applies: the value is accepted as a filter only where Chat and Cowork unified is available.